**Why a Claude token dashboard overcounts**

Inflated token totals in an OpenTelemetry dashboard can come from adding every span in a trace. With Claude SDK spans and a Console telemetry destination both active (beta; destinations deliver API spans on the Claude API only), one Messages API request reports identical usage at three levels: the SDK's CLIENT span, the API's SERVER span, and the model-run spans below it. The fix is a single source per request. Restrict the sum to SERVER spans, or alternatively to `anthropic.model_request` spans, leave the CLIENT span out of that sum, and add `anthropic.compaction` spans when they are present.